A developer at a marketing agency keeps an inventory of Claude chats and projects. It adds a row on creation and removes it when a deletion event arrives. Over time the inventory lists items that no longer exist.

The events come from the Compliance API Activity Feed, where the absence of a `*_deleted` activity does not show that content is still there. When the organization's retention policy deletes a chat, project or published artifact, the feed records no `claude_chat_deleted`, `claude_project_deleted` or `claude_published_artifact_deleted` activity.

What the feed does capture is an admin changing the policy. That change appears as a `data_retention_periods` update in a `claude_organization_settings_updated` activity. The inventory can watch for that update to learn when the policy changed, and it should stop treating "no deletion event seen" as meaning that an item exists.